Omar, a data analyst trying his first assistant, told Claude about his arithmetic function and waited for it to execute. Nothing ran; the reply simply named the function and gave an expression. That is how a custom tool works in the Claude Cookbook calculator recipe (April 3, 2024) for the Claude API: Claude asks for the call, and the application performs it.

The recipe handles this with a small Python dispatcher that looks at the tool's name:

```python
def process_tool_call(tool_name, tool_input):
    if tool_name == "calculator":
        return calculate(tool_input["expression"])
```

`tool_name` and `tool_input` come from the `name` and `input` of Claude's `tool_use` block, the content block that holds the request. `calculate` is the application's own function, which evaluates the expression and returns a string. Omar needs to call such a dispatcher himself and send its output back to Claude.